**Q: Playground plugin for Claude: how many templates, and what are they called?**

Six are built in. The Playground plugin, listed in the Claude marketplace, generates interactive single-file HTML explorers called playgrounds, and you can choose among these templates:

1. Design Playground
2. Data Explorer
3. Concept Map
4. Document Critique
5. Diff Review
6. Code Map

Each one targets a different kind of work. Design Playground covers visual components, Data Explorer covers SQL queries, API calls and regex patterns, and Concept Map covers knowledge mapping and educational tools. Document Critique handles review workflows with approve/reject actions, Diff Review handles line-by-line code review, and Code Map visualizes codebase relationships and data flow.